**Prerequisites for a report with chat and session tags**

A Usage and Cost Analytics API report with chat and session tags counts tagged chats and Claude Code and Cowork sessions along with claude.ai projects. It needs access, a tag key such as `cost_code`, and an Analytics API key, which you get by completing the prerequisites for a report by project tag. Tagged projects are optional for this report. The feature is in beta for eligible Claude Enterprise organizations.